Owen sets up a new laptop for his mobile app work, installs Claude Code in VS Code, and sees a panel that doesn't match the one on his old machine. He wonders whether to switch back.

Since Claude Code 2.1.339, new installs of the VS Code extension start in the panel's new look. To go back, Owen turns off `claudeCode.newLook` in the settings.

The same release added several things to the new look, which he may want to try first:

- Suggested tasks: Claude can suggest a follow-up, and one click starts it in a new session.
- Find in the chat, with Ctrl+F (Cmd+F on macOS).
- Session renaming by Claude, when asked or when the topic has clearly changed.
- Forms for answering MCP servers that ask for input.